`804820989669` is the Anthropic AWS account whose callers the IAM roles trust in the Terraform setup for a Claude Enterprise Frontier Safeguards (EFS) Amazon S3 bucket. The account exists only in the standard AWS regions, which is why the file works nowhere else. Two name patterns inside it define callers. `storage_callers` is the caller pattern of the transcripts role, and `review_callers` is that of the review role:

```hcl
anthropic_account_id = "804820989669"

storage_callers = "arn:aws:iam::${local.anthropic_account_id}:role/anthropic-storage-broker-*"
review_callers  = "arn:aws:iam::${local.anthropic_account_id}:role/anthropic-review-broker-*"
```